**We're putting a second install of our existing Claude Enterprise MCP tunnel on another cluster. I figured each install needs its own set of connectors in claude.ai, so should I ask for duplicates?**

No, don't duplicate them. The rule is one custom connector for each MCP server behind the tunnel, and the number of installs doesn't change it. When you add another install of a tunnel that already exists, skip every server that already has a connector.

Suppose three MCP servers sit behind the tunnel and two of them already have connectors. Only the third needs a new one, which an Owner (or Primary Owner) adds under **Organization settings > Connectors**. The new install does need its own test: repeat a tool call until its `mcp-proxy` log shows `request completed` with status `200` or `202`.